Crunched, an AI Excel analyst for finance and consulting professionals, has two time-savings figures in Anthropic's case study about it. Its customers reported over 50% time savings on Excel modeling tasks with Claude Sonnet 4.5. Separately, the case study credits Claude Sonnet 4.5 and Claude Opus 4.5 with helping Crunched deliver up to 50% time savings across Excel modeling tasks in investor and advisor workflows.